An agent product may want to tell users what step comes next without exposing the model's reasoning. With Claude Fable 5.2, that combination comes from setting `thinking.display` to `"updates"`, a value that is in beta: the narration written between tool calls is returned as text and the reasoning stays out of view. A product that wants the reasoning alongside that narration should choose `"summarized"`, which returns both. Either way, the narration is carried in `thinking` blocks of the Messages API response.